**Someone pushed to the branch while my marketplace validation was running. How can I tell which version got checked?**

Look at `commit_sha` in the report. The Claude Enterprise Plugins API sets it to the commit that was validated, so you can compare it with the branch history.

The `ref` field is less precise, since it gives only the branch name. It is `null` when you passed a commit SHA, when you named no branch and the default branch was read, and when you validated an archive.

Archives need more caution. For a `.zip` downloaded from a Git host, `commit_sha` is the commit that the host recorded in the ZIP file's comment field, if there is one, and that value is not verified.